**Rollout plan: responsibilities when adopting workload authorization grants**

Adopting workload authorization grants (WAG), the beta mechanism by which self-hosted Claude Managed Agents obtains OAuth access tokens for agents, involves three roles on the server side.

**The server operator** prepares the ground. All servers must be on the latest release, and the deployment needs its own issuer and signing key, shared with no other deployment. An API client aimed at the server is required too. The operator then runs a five-part sequence, and runs it anew for every MCP server added: get the other owners to accept grants, check that the standard steps fit the server, allow the hosts and list the authorization server in the settings file, check all host entries, and restart.

**The authorization server's owner** runs a server that fits grants, or open-source Keycloak with extra setup. This owner's rules define how far an agent's access reaches. The scope requested from the Managed Agents side can't be relied on as the limit, because by default any caller holding a role can create agents and vaults and thereby choose it. A rule broader than one agent will admit others, so its width deserves review.

**The MCP server's owner** sets that server up to accept grants and must be someone you trust. The MCP server is free to use a token it receives, pass it along, or write it into a tool result that becomes part of the session history. Vet the operator before listing the server.